**Q: New to the Anthropic Python SDK here. Could someone show me how to print the IDs of one customer's registered buckets for Enterprise Frontier Safeguards?**

The Claude Admin API calls those buckets External Storage, and the Python SDK exposes the list call under the beta namespace as `client.beta.organization.external_storage.list`. Pass the customer's user profile ID in `user_profile_ids` and loop over the result:

```python
client = anthropic.Anthropic()

storages = client.beta.organization.external_storage.list(
    user_profile_ids=["uprof_011CZkZCu8hGbp5mYRQgUmz9"],
)

for storage in storages:
    print(storage.id)
```

Swap the sample ID for your customer's. The list can hold up to 10 user profile IDs. The call corresponds to `GET /v1/organizations/external_storage`.